Creating agents and skills, handling proposals, and managing types, spaces and sharing are all represented in the tools of one Claude marketplace product, Tana. Agent and skill creation appear as `createAgent` and `createSkill`. Proposals have two tools, `listProposals` and `approveProposals`. Types are named in `getTypes` and `manageTypes`, spaces in `manageSpace`, and access and sharing in `manageAccess` and `getShareLink`. Together these make up nine entries in the tool list on Tana's claude.com page.